On his first week, an agile coach wants to find a team's scrum board in Jira Cloud, see which iteration is running now, and learn how the columns are set up.

Three calls from the Jira Agile API cover this, as listed in the Jira API reference of the jira-api skill in Anthropic's claude-tag-plugins repository:

```
GET /rest/agile/1.0/board?projectKeyOrId=PROJ&type=scrum
GET /rest/agile/1.0/board/{id}/sprint?state=active
GET /rest/agile/1.0/board/{id}/configuration
```

The first lists boards and filters by `projectKeyOrId`, `type` (`scrum`, `kanban` or `simple`) and `name`. The second lists a board's sprints by `state`, which is `active`, `future` or `closed`; the running iteration is the `active` one. The third returns the board's column mapping, estimation field, swimlanes and filter.